# What "Sandbox unavailable" means in the Claude Science desktop app on Linux

The Linux version of the Claude Science desktop app (now closed, with Claude Science moved into Claude) starts with `claude-science serve`. Its sandbox depends on two programs: bubblewrap 0.8.0 or later, whose command is `bwrap`, and socat, which the sandbox needs for networking. When a requirement isn't met, the command stops with a message that begins `Sandbox unavailable:`.

The first kind of failure is location. In version 0.1.71 and later, Claude Science runs bubblewrap and socat only from the system folders that the message lists or from a copy you have approved, and it ignores your PATH. Both `bwrap not found in` and `bwrap was found on PATH at` therefore mean that bubblewrap isn't in a system folder. Install both programs with your distribution's package command. Without administrator access, use the `claude-science sandbox approve` command that the message prints.

The second kind is age. A message such as `/usr/bin/bwrap is too old` names a bubblewrap older than 0.8.0. Run `/usr/bin/bwrap --version`, using the path from the message, then upgrade or approve a newer copy of your own. Ubuntu 24.04's repositories have a suitable version, and Ubuntu 22.04's don't.

The third is system policy. With `bwrap cannot create unprivileged user namespaces`, the kernel or an AppArmor profile is blocking the sandbox. The message lists settings to check on Ubuntu, Debian and other distributions, and changing them requires `sudo`.

The fourth is networking. `socat is required for Linux sandbox networking` means that no system folder holds socat, so install it with the package command. Approving your own copy gets the app started, but code that Claude runs has no network access until socat is in a system folder. Until then, environment setup fails with `Package downloads are being blocked by network policy`.